In a Claude Platform eval, `status: error` marks a case where the grader (the scoring function) crashed on a model's output. It separates a broken scoring step from a wrong answer. Recording the same event as a model failure would charge the model for a fault that lies in the grader, so a crashed case gets this status instead of a failing score.